An official internal document, knowledge base article or policy earns High confidence, with one caution: check its date, since the trust holds only if it is not clearly outdated. CRM notes, support tickets and meeting notes sit one step lower, at Medium-High, as they can be subjective or leave things out. These are Tier 1 and Tier 2, the top two of five source tiers that Claude is told to use in the `/customer-research` skill, found in the customer-support plugin of Anthropic's knowledge-work-plugins repository.